Declaring a second, more intelligent model that the request's main model can consult for planning takes one entry in the `tools` list of a Claude API request. Two identifiers mark that entry as the beta, server-side advisor tool. The dated one, `advisor_20260301`, goes in `type`, while the plain word `advisor` goes in `name`.

```json
{"type": "advisor_20260301", "name": "advisor", "model": "claude-opus-5"}
```

The third field, `model`, holds the consulted model's ID. Here it is Claude Opus 5, a valid advisor for an executor (the request's top-level model) such as `claude-sonnet-5`.